In the design notes for a bike-share support bot, one line reads: "pick a storage location now, switch it after launch if needed." The developer who wrote it assumes the choice is an ordinary toggle.

On Claude Platform, that choice is the workspace geo, and the plan to switch later won't work. Workspace geo decides where data is stored at rest and where endpoint processing, such as image transcoding and code execution, takes place. It is fixed at the moment a workspace is created, and no later edit can change it. There is also nothing to switch to at present, because `"us"` is the only workspace geo on offer.

Where the model itself runs is a separate, independent setting called inference geo. It can vary per request through the `inference_geo` parameter on Claude 4.6 and later models.